Runway (runway.team), a connector for Claude aimed at mobile app releases, comes with tools for checklists, regression and triage. Checklist items are covered by `create_checklist_item` and `get_checklist_item`. The regression tools are `create_regression_items` and `create_regression_step_checklist_item`, and the triage tool is `create_triage_issue`. The connector gives AI agents access to the user's Runway instance.